**Q: I keep tweaking my prompts by feel and can't tell whether they're improving. Does the "Claude on Google Cloud" course show how to test prompts properly?**

It has a module for that, called "Prompt evaluation", which is the second module of the Claude Academy course "Claude on Google Cloud". After an introductory lesson with the same title, it covers "A typical eval workflow" (eval is short for evaluation), "Generating test datasets" and "Running the eval". Two grading approaches then get a lesson each: "Model based grading" and "Code based grading". The module ends with the "Quiz on prompt evaluation", and it comes directly before the module on prompt engineering techniques.